`CreateVault`, `UpdateVault`, `ArchiveVault` and `DeleteVault` are the write-side vault actions in AWS IAM for Claude Platform on AWS. `CreateVault` authorizes `POST /v1/vaults`. `UpdateVault` authorizes `POST /v1/vaults/{id}` and also the routes that create, update, archive and delete individual credentials. `ArchiveVault` authorizes `POST /v1/vaults/{id}/archive`, and `DeleteVault` authorizes `DELETE /v1/vaults/{id}`. A policy that denies all four, each with the `aws-external-anthropic:` prefix, blocks every write route under `/v1/vaults`.